**Timeline: one day in the life of a data-cleanup session**

This timeline follows a session on Claude Managed Agents (beta, `anthropic-beta: managed-agents-2026-04-01`) and marks which settings could change at each point.

**09:00.** The developer saves an agent configuration with CreateAgent (`POST /v1/agents`). Nothing else can start earlier, because a session needs a pre-created agent.

**09:05.** CreateSession (`POST /v1/sessions`) creates the session. The request includes `vault_ids`, which identify the vaults that hold credentials, and a `budget` cap of "2000". Budget amounts are in cents, so the cap is $20.

**09:06.** The task goes in as a user message through SendEvents (`POST /v1/sessions/{session_id}/events`).

**11:30.** The session needs a clearer name and a ticket reference. UpdateSession (`POST /v1/sessions/{session_id}`) changes both `title` and `metadata` on an existing session, so one call is enough.

**13:00.** A manager asks for a tighter cap. The list cost consumed so far is $12. A new cap of "1200" equals that cost and "1000" is below it, so neither is allowed. The developer sets "1500", which lowers the cap and still exceeds the consumed amount.

**15:10.** The job turns out to be larger than planned. UpdateSession moves the cap up to "3000", since the cap can go in either direction.

**16:00.** The work now calls for a second vault. An UpdateSession request containing `vault_ids` is rejected because the field is create-only. The developer calls CreateSession again for the same agent and passes both vault IDs in that request.